**We're moving our incident channels to self-hosted runners with a Claude Tag channel rule. Will the connectors in the rule's bundle keep working, including the federated ones?**

Don't count on all of them. A channel rule attaches bundles to Slack channels by name pattern, and the connectors in those bundles might not work in a self-hosted environment. A self-hosted Agent Proxy helps: it lets sessions on your runners use the connectors that the proxy supports.

Federated connections are the exception. They need an Anthropic-hosted environment, so Claude can't use them in a self-hosted one, even with the proxy in place. Before an Owner picks an environment on the rule, check which connectors its bundles bring and whether any of them are federated.